An admin has to act first before dictation into other apps works on a computer that has a Claude device policy. Until the admin switches it on, the feature remains off on that machine. This rule applies to quick write, the Claude Desktop voice feature that the Claude changelog described as rolling out in beta on December 17, 2026.